**Q: Getting `invalid_client` when connecting my MCP client, which uses a metadata URL as its ID. What does it mean?**

That is one of the two errors for failed validation in the Client ID Metadata Documents flow of MCP authorization, version 2026-07-28. When the authorization server fetches your JSON metadata and validation fails, it returns an error response to the user with `error=invalid_client` or `invalid_request`. Review what the server validates: whether the document's `client_id` matches its URL, whether the request's `redirect_uri` is in the allowed list, and whether the document structure is valid. The server may optionally also check your domain against a trust policy.